**Accepting or declining a Zoom Video SDK cloud recording**

Participants may need to consent when a cloud recording begins in a Zoom Video SDK session, and declining causes the user to leave the session. The Zoom plugin's Windows guide in anthropics/knowledge-work-plugins gives one call for each choice:

```cpp
handler->accept();   // Accept recording
handler->decline();  // Decline (will leave session)
```

These lines are alternatives for answering the request. The `handler` pointer reaches the application as the second argument of the `onCloudRecordingStatus` delegate callback, and its type is `IZoomVideoSDKRecordingConsentHandler*`.